**Model effort, initial session events and threads delta streaming in `ant`**

*Question:* Experienced Managed Agents user here. I know delta streaming for events came in `ant` 1.14.0. Did threads get it then too, and when did model effort show up?

*Answer:* Threads came later, in the same release as effort. Version 1.19.0 of Anthropic's `ant` CLI (anthropics/anthropic-cli), released on 2026-07-22, added API support for three Managed Agents features: model effort, initial session events and threads delta streaming. You are right that event delta streaming dates from 1.14.0 (2026-06-30), but delta streaming for threads was listed as its own addition in 1.19.0. For model effort, initial session events or thread deltas, 1.19.0 is the version that brought them.